Claude Tag, Claude working in a team's channel threads, begins a thread without any copy of the team's code. It clones the repository once a user names that repository in a message. For this reason, a request to reproduce and fix a reported bug should state which repository is meant, along with a point at which Claude should stop, such as once CI passes.